**Refused tarball hosts for an `npm` plugin source in Claude Code**

The `package` field of an `npm` plugin source in `marketplace.json` can hold an `https` link to a package's tarball file, but not on every host. Claude Code refuses a tarball link on github.com, gist.github.com, gitlab.com, bitbucket.org, or git.sr.ht, and the install fails. A GitHub release download is refused as well. The exception is a GitLab npm registry link under `gitlab.com/api/v4/`, which isn't refused by this rule.